# Design note: recording the outcome of a clarifying question

**Context.** Our Python Agent SDK application logs what happened each time Claude used `AskUserQuestion`, the built-in tool for asking the user clarifying questions during execution. The logger reads the tool's output from `UserMessage.tool_use_result`.

**Outcomes to distinguish.**

1. *The user typed a reply.* `response` holds freeform text written in place of answering. Claude then receives "The user responded: ..." and not the answer list, so the log should record that text as what Claude saw.
2. *The user was away.* `afkTimeoutMs` is set when the dialog resolved itself after that many milliseconds of inactivity. The key is absent if the user answered.
3. *The user chose options.* `answers` maps each question's text to an answer string.

```python
def describe(result):
    if result.get("response"):
        return ("freeform", result["response"])
    if result.get("afkTimeoutMs") is not None:
        return ("auto_resolved", result["afkTimeoutMs"])
    return ("answered", result["answers"], result.get("annotations"))
```

**Storage decisions.** Answer values are stored as strings. On input the permission system fills `answers`, and a multi-select answer is the selected labels joined by commas. A list of labels is accepted on input but is coerced to the joined form, so the log doesn't need a list type.

Annotations can be matched to answers without extra bookkeeping because both use the question text as their key. An annotation may contain `notes`, the user's free-text comments on the selection, and `preview`, the preview content of the selected option.

**Excluded from the user-facing history.** The tool's optional `metadata` input, for example `{"source": "remember"}`, is analytics metadata that isn't displayed to the user, so our history view omits it as well.